**When the Claude API starts clearing tool results, which ones go and how many survive?**

The oldest go first. With the `clear_tool_uses_20250919` strategy in context editing (beta, header `context-management-2025-06-27`), the API removes the earliest tool interactions and preserves the most recent ones. How many survive depends on the `keep` option, which counts tool use/result pairs, meaning a call from Claude together with the result returned for it. Without `keep`, 3 pairs remain. This Python edit raises that to 5:

```python
{
    "type": "clear_tool_uses_20250919",
    "keep": {"type": "tool_uses", "value": 5},
}
```

Age doesn't decide every case. Tools named in `exclude_tools` are never cleared, and a call you answered with `status: "running"` is left in place along with its results.